An infrastructure intern named Wen is about to bring up the team's first container for running Claude coding sessions in-house. She worries that a mistake in her setup will make it crash and relaunch nonstop, so she has begun drafting a shell loop with `sleep` between attempts.

She doesn't need the loop if she uses the Docker Compose recipe for a Claude Code self-hosted runner, the process that executes cloud sessions in a self-hosted environment (public beta on Team and Enterprise plans). The recipe sets `restart: always`, and Docker waits longer before each restart of a container that keeps exiting, up to a ceiling. A runner that can't start therefore doesn't restart in a tight loop.

The growing delay doesn't fix the failure, so Wen still has to find out why the runner exits. The recipe is also intended for evaluation only, since restarts reuse the container's filesystem.